The loop in an energy utility's outage-analysis agent does the same thing after every response: append it, add a `user` message, send. The agent runs slow grid models as async tools, answered first with `status: "running"`, and also uses the MCP connector. One fixed step isn't enough.

On the Claude Messages API, a response can hold a `server_tool_use` or `mcp_tool_use` block with no result yet, and the API runs that call on the next request. The loop should branch on `stop_reason`:

| `stop_reason` | Next request |
| --- | --- |
| `pause_turn` | Send the response back with no `user` message after it. |
| `tool_use` | Answer the response's `tool_use` blocks in one `user` message. |
| Another value, such as `max_tokens` | Leave the response out of `messages`. |

In the `pause_turn` case, a finished grid model's late result waits until after the next response that isn't paused. In the `tool_use` case, late results can join the message, and a wait call shouldn't be held.